**We want about ten sandboxes running concurrently, with restricted egress. How do I tell Claude Managed Agents that when defining a self-hosted environment?**

You don't declare either one to Anthropic. The whole configuration of a self-hosted environment is a single field:

```python
config={"type": "self_hosted"}
```

It has no sub-fields for pools, capacity or networking. With `self_hosted`, tool execution happens on infrastructure you control, so how many containers you run and what network access they get are decisions made on your own side.

One exception matters for egress. `web_search` and `web_fetch` run on Anthropic's servers, so your network rules don't cover them. Turn them off or restrict them with `allowed_domains` / `blocked_domains` in the agent toolset.